**We're moving from the direct Claude API to Claude Platform on AWS. Do I need to relearn how Skills are wired up?**

Mostly not. Cloud platforms that offer Agent Skills follow the same details as the Claude API: each Skill is listed by `type` and `skill_id` in `container.skills`, the code execution tool is required, and the container has no network access or runtime package installation.

Exceptions fall in two places, the sharing scope of custom Skills and each platform's availability, so check both for your platform. Skills are stable on Claude Platform on AWS, Claude Models on Google Cloud (Anthropic managed) and Microsoft Foundry. Foundry shows what an availability exception looks like: only deployments hosted on Anthropic are covered, and `GET /v1/skills/{skill_id}/versions/{version}/content`, the skill version download endpoint, is unsupported there.